**Q: I maintain an MCP server. Some of its tools are listed for the server's own UI, and Claude Code cloud sessions report them as unavailable. How do I let Claude call them?**

Add `model` to the tool's `_meta.ui.visibility`. When a Model Context Protocol (MCP) server lists a tool for its own interface and not for Claude, a Claude Code cloud session leaves that tool out of the available number in a count such as `3 of 13 tools available`. With `model` in that field, Claude gets the tool.

Only the server's maintainer makes this change. Someone who merely connects to the server has nothing to fix for this cause.